**Hard-coding paths and options after copying a plugin hook**

Once a plugin's hook lives in Claude Code managed settings on the remote machine of a Claude Desktop SSH session, it no longer receives the plugin's path or option values, so they must be written in by hand. The new script folder's path goes wherever `CLAUDE_PLUGIN_ROOT` stood. An option's value takes the place of `CLAUDE_PLUGIN_OPTION_<KEY>`, or of `${user_config.<key>}` in the hook. Secrets are never written in this way: drop the arguments that carry one, and let the script load it from a file readable only by the people the hook applies to.